**Different preparation on Claude Platform and Claude Enterprise**

Existing data remains under Anthropic's key, so a Claude Platform team adopting customer-managed encryption keys (CMEK) with Google Cloud KMS does best to use a new workspace, and whichever workspace it uses must retain data. A Claude Enterprise team prepares by learning which features change or turn off. The setup itself falls to an Owner or Primary Owner on Claude Enterprise and to an Organization Admin on Claude Platform.